An agent is supposed to remove files when the job calls for it, yet Claude Fable 5.2 will not touch deletion at all. Check its instructions for the word "never", which the model treats as allowing no exceptions. When the goal is for the model to keep responsibility over the action, state the exception plainly: replace "never delete files" with "ask for approval before deleting files". The developer's own confirmation step stays in place for risky or irreversible actions.